**`search_result_location`**

`search_result_location` is the `type` value that every citation of a search result carries in the Claude Messages API. A search result is a `search_result` content block holding your own text. Besides `type`, the citation has six fields. `source` and `title` identify the result, and `cited_text` holds the cited text. `search_result_index` gives the result's position in the request, while `start_block_index` and `end_block_index` mark the range of text blocks cited.

```json
{
  "type": "search_result_location",
  "cited_text": "Rate Limits: The API allows 1000 requests per hour per key.",
  "source": "https://docs.company.com/api-guide",
  "title": "API Documentation",
  "search_result_index": 0,
  "start_block_index": 1,
  "end_block_index": 2
}
```